An architect reviewing a design for a Zoom transcription bot on Linux wants to know the order of operations: what must happen before the bot can receive any audio or video, and how the code learns that a stage has finished.

The Linux guide in the Zoom plugin for Claude lays out the core workflow of a Zoom Meeting SDK for Linux application in four steps. First comes InitSDK, which initializes the SDK. Second is AuthSDK, which authenticates with a JWT; the OnAuthComplete callback signals this step. Third is JoinMeeting, signalled by the onInMeeting callback. Fourth, the application subscribes to raw data.

Callbacks are functions that the SDK calls back into when an event occurs. In the guide's examples, successful authentication triggers the join, and raw data subscriptions are made after joining, so the architect can check that the design follows that sequence.